**Q: A few of us already have connectors set up in our own claude.ai accounts. Is the BigQuery connector in Claude Tag just reusing those?**

No, the two are separate. The BigQuery connector in Claude Tag is not tied to the personal connectors that members set up in claude.ai. It is a connector that an admin adds under Organization settings > Claude Tag > Claude's connectors, and it calls BigQuery's HTTP API. For authentication it uses a Google Cloud service-account key created for Claude rather than a member's credential. To let Claude query BigQuery from Claude Tag channels, an admin has to set up this connector itself.